Farah, a backend engineer, has two settings files that disagree. One, lower in precedence, approves all project MCP servers; another, higher in precedence, says not to. In one checkout Claude Code prompts her for each server in `.mcp.json`, and in a fresh folder it approves them all.

The setting involved is `enableAllProjectMcpServers`, and folder trust changes how conflicts resolve. In a trusted folder, meaning one whose trust dialog she accepted, a `false` in a higher-precedence file overrides a `true` in a lower one. In a folder she hasn't trusted, a single `true` in any honored file is enough to approve every project server.

Honored sources in an untrusted folder include user settings, managed settings and `--settings`, while the shared `.claude/settings.json` is ignored. To keep one server out in both cases, Farah can reject it by name:

```json
{
  "disabledMcpjsonServers": ["filesystem"]
}
```